**Q: I'm passing my session ID as the first argument to `client.beta.sessions.resources.delete`, the same way I did for `add`. Is that right?**

No. In the Anthropic TypeScript SDK, the methods that act on one resource of a beta Managed Agents session take `resourceID` first, not `sessionID`. That applies to `retrieve`, `update` and `delete`:

```ts
client.beta.sessions.resources.retrieve(resourceID, { ...params })
client.beta.sessions.resources.update(resourceID, { ...params })
client.beta.sessions.resources.delete(resourceID, { ...params })
```

All three target `/v1/sessions/{session_id}/resources/{resource_id}`. `retrieve` uses GET and returns `ResourceRetrieveResponse`. `update` uses POST and returns `ResourceUpdateResponse`. `delete` uses DELETE and returns `BetaManagedAgentsDeleteSessionResource`. The session ID comes first only for `add` and `list`, whose path ends at `/resources`.